`plugin_name_taken` is a `409` error from `POST /v1/organizations/plugins` in the Claude Enterprise Plugins API, meaning the name is already used in that marketplace. If an earlier attempt of yours might have created the plugin, first find out whether that upload was stored. Upload a version to `details.plugin_id` only if it is the plugin you meant to update, because someone else might have made it. Otherwise, or when `details.plugin_id` is absent, change the manifest `name` and upload under the new name.